**From one request to a Ruby object**

Dana teaches an evening Ruby class and wants the shortest demo in which a question to Claude comes back as an object her students can inspect, with no hand-written parsing on the slide.

The basic structured output pattern in the Anthropic Ruby SDK takes two steps after the classes are defined. She calls `messages.create` with `output_config` naming the class that describes the expected format, then reads `parsed_output` from the returned message:

```ruby
class FamousNumber < Anthropic::BaseModel
  required :value, Float
end

class Output < Anthropic::BaseModel
  required :numbers, Anthropic::ArrayOf[FamousNumber]
end

message = anthropic.messages.create(
  model: "claude-sonnet-5-6",
  max_tokens: 1024,
  messages: [{role: "user", content: "give me some famous numbers"}],
  output_config: {format: Output}
)

message.parsed_output
```

The last line returns an instance of `Output`, whose `numbers` field holds `FamousNumber` instances. Her students see their own class in the result.